A finance partner reviewing AI spending sees that one model costs more per token and assumes it must be the pricier choice overall. JetBrains measures the question differently. Alongside its evaluations it keeps three leaderboards: best quality, best cost per task, and fastest model. Cost per task counts what it takes to finish a piece of work, while per-token price counts only each unit of text. In an interview with Anthropic published in August 2026, JetBrains CTO Vladislav Tankov said Claude Fable 5 is more expensive per token, yet its cost per task is lower in some cases, particularly for more complicated, long-running work. His claim covers some cases only, so the finance partner should compare by task type.